Oskar administers Slack for a manufacturer with one workspace for engineering and another for sales. He has been pasting identical guidance for Claude into every sales channel, one at a time.

A workspace-level setting saves the repetition, because channels inherit their workspace's settings. The Claude Tag API, in beta for organizations on a Claude Enterprise plan, has three workspace endpoints under `https://api.anthropic.com/v1/organizations/claude_tag`. `GET /slack_workspaces` lists the organization's workspaces, `GET /slack_workspaces/{id}` reads one workspace's settings, and `POST /slack_workspaces/{id}` changes them.

Oskar lists the workspaces, reads the sales workspace's current values, and then changes its `instructions`, the guidance that Claude reads in every session. Where a channel has its own value, sending `null` for that setting on the channel returns it to the inherited one. Reading a channel with `include_inherited=true` shows the values that apply and where each comes from.